Local sessions, in Anthropic's Compliance API, are Cowork, Claude Code, and other sessions that users run on their machines or in Claude add-ins while signed in with their Claude Enterprise account. The local session endpoints return them, using a Compliance Access Key with `read:compliance_user_data`. A local transcript has a defined viewpoint: it shows what Claude was asked to do and what Claude returned. It is not an account of what occurred on the device.